Marguerite, an operations analyst at a food co-op, is building a report of which Claude settings in Slack are decided for the whole team rather than room by room. She needs to know what identifier marks those cases.

The `anthropic_beta_claude_tag_slack_channels` data source in the public-beta Anthropic Terraform provider records, in `sources`, the settings level behind each Claude Tag setting. The level she wants is `slack_workspace`. Under `items.sources.instructions`, `items.sources.model` and `items.sources.reply_mode`, it has one read-only string, `slack_workspace_id`: the workspace's identifier, starting with `slws_`.

```
items.sources.instructions.slack_workspace.slack_workspace_id
items.sources.model.slack_workspace.slack_workspace_id
items.sources.reply_mode.slack_workspace.slack_workspace_id
```

She turns on `include_inherited` so that every member of `sources` names its level. The data source's required argument is also called `slack_workspace_id`, but it takes Slack's identifier for the workspace, not the workspace object's `id`, so she keeps the two values in separate columns.